**Writing retry logic for the EFS attach call. What do I branch on, and do I need rollback?**

Branch on `error.details.error_code`. When an Admin API workspace update fails to attach a customer-owned bucket for Enterprise Frontier Safeguards (EFS, in beta), that field names the cause. The attach codes are `human_review_on_with_external_storage`, `approval_required`, `baa_confirmation_required`, `workspace_policy_violation`, `transcripts_storage_required`, `storage_not_attachable`, and `storage_profile_mismatch`.

A request that fails with one of these codes changes nothing, with one exception: the `message` may list changes that were saved. Log the `message` and read it before assuming the workspace is untouched. Each code points to something to fix first. For example, `storage_not_attachable` usually means that the bucket isn't activated or that `external_storage_id` doesn't name External Storage in your organization, so correct that and send the request again.